Outcomes in Claude Managed Agents pair a session's kickoff with a rubric, a set of criteria that the harness grades the work against and iterates on. They are the default for a job with one checkable deliverable: an artifact, a report, a PR or a dataset. Each criterion should be explicit and gradeable independently of the others. "A CSV with a numeric `price` column per SKU" meets that standard, while "a good report" does not.